**Minutes or hours? How the unit is decided**

The magnitude of a figure is never accepted as evidence of whether it means minutes or hours; only a header or a unit column settles that. Two situations lead to a flag on both rows and no converted value in the dataset: a time with no declared unit, and a routing in minutes paired with actuals in hours for one operation. The exception is the backflush check, which looks for ERP-posted standard times and may convert internally provided it prints that fact. Claude for Manufacturing's `data-consolidate` skill lays down this treatment.